To get visual output that matches a designer's vision, the best and most efficient route is to state what is needed up front, according to Anthropic product designer Nate Parrott. He spends a lot of time writing prompts before designing, and the method varies: a voice note recorded on a walk with the transcript pasted in afterward, text typed into his phone's Notes app, or dictation through the voice button. The aim is to settle the idea away from the computer so Claude can execute it exactly once he sits down. This is his first tip for Claude Design, published July 24, 2026.